When sessions have finished and sandboxes are stopped, what remains in a self-hosted Claude Managed Agents upgrade? You first protect your data, because the schema change that comes with the upgrade can't be undone: make an encrypted database backup (patch releases excepted, as they don't migrate), and go no further if the command reported an error. You then start the new release, letting it migrate the database before your server comes up. Last, you check the result by opening a session and having the agent run a command. Kubernetes and Docker Compose deployments share this order.